**Grafana MCP Server: which tools cover alerts?**

Alerting tools in the Grafana MCP Server, a plugin in the Claude marketplace on claude.com, include these four:

- `alerting_manage_routing`
- `alerting_manage_rules`
- `alerting_manage_silences`
- `get_alert_group`

Three of them share the `alerting_manage_` prefix and are named for alert routing, alert rules and silences. The fourth, `get_alert_group`, follows a different naming pattern, so searching the tool list for the `alerting_` prefix alone will miss it. Alerting is one of the areas named in the plugin's description, which says the server gives access to Grafana dashboards, datasources, alerting, and more.